Sorting through an inbox, condensing an email thread into a summary, writing a reply that sounds like the sender, and finding a time to meet are four tasks that Claude can take on inside Microsoft Outlook. The add-in responsible is Claude for Outlook, part of Claude for M365. An organization that wants it needs an admin to act first, because deployment requires a one-time Microsoft Graph consent completed beforehand.